**My script streams session events and answers the agent's custom tool calls. It works nicely on my laptop, so can I just deploy it as is?**

That loop suits development, but it has a weakness in production: it does not survive a restart. With Claude Managed Agents, a custom tool call makes the session go idle with the stop reason `requires_action` until your application answers. A loop built on the Python SDK's `client.beta.sessions.events.stream(session_id=session.id)` provides those answers from a running process. For production, register a webhook for `session.status_idled` instead, so that the idle session triggers your handler. Note the spelling: the streamed event type is `session.status_idle`, while the webhook is `session.status_idled`.